**Q: Worried newcomer here. What if bad luck makes a perfectly good Claude model/effort setting flunk my eval during a cost search?**

That's a false fail, and it is the cheaper of the two possible errors in the model × effort cost walk. Its only effect is to move the walk one cell to the right, meaning the same model tier at higher effort. A false pass does more damage, since it sets the cost bar and prunes the true winner. There is also a rule that covers your case: when a cell misses the quality floor by a margin inside the noise bar (the score variation between repeat runs), you re-test it before the walk steps right on its account.